A supermarket chain's developer applies one shortcut to everything her inventory of Claude in Slack fails to return: missing channels and missing workspaces alike get the label "nothing configured, skip". The chain uses a Slack Enterprise Grid with a workspace per distribution center.

Those two absences need different handling. The Claude Tag API (beta; Claude Enterprise organizations only) leaves both channels and Grid workspaces out of its lists when they aren't set up.

For a channel, the outcome can be worked out. It stores no settings and follows its workspace, so the workspace's values from List Slack Workspaces, read with `include_inherited` set to `true`, describe it.

For a Grid workspace that isn't set up, the lists don't include it, and the place to check is claude.ai. She replaces the single label with two: "follows workspace" for channels and "check in claude.ai" for workspaces.